Where are the steps for withdrawing the permissions that Anthropic received when your AWS account, Google Cloud project, or Azure subscription was linked? Open that account's page in Anthropic's Verification Portal and read the part headed **How to revoke**. You can follow it whenever you choose. The account remains linked after you do, though a revoked AWS account or Google Cloud project needs the access granted again before it can be refreshed.